**Q: Tool access for Claude in Slack: per channel only, or can a whole workspace get it?**

Either target works. Tool access in Claude Tag, where Claude answers mentions in Slack threads, comes from a Claude Tag Bundle. A Bundle is a named set of access to your tools.

The Claude Tag API attaches a Bundle to a Slack workspace or to a Slack channel. A script that gives `#incident-response` its tools, for instance, would attach a Bundle to that channel, while attaching to the workspace is the option at the workspace level. The API is in beta, is available only to Claude Enterprise organizations, and needs a key with `write:claude_tag` to make changes.